**We have dozens of AI agent ideas and no way to choose. How did Impel decide which ones to fund?**

Impel, the automotive AI company in Anthropic's case study, started from a stack-rank of its biggest business problems and funded them like investments. Leadership collected close to 100 agent candidates and culled the list to fewer than 40, in the range of 30 to 40. Every remaining candidate was mapped to one of six root-cause clusters, groups of ideas that share an underlying problem. The clusters ranged from revenue leak & retention risk to talent performance & ramp speed.

Scoring happened at the cluster level. Impel rated each cluster on impact and build complexity, then placed it in one of three buckets: fund-now, back-half, or next-year.